**Faster return to an earlier Claude Code conversation**

Two delays in reopening a conversation were removed in Claude Code 2.1.268. One was the wait for SessionStart hooks before the conversation was displayed; it now shows up right away. The other came with the first message, which used to re-read the entire transcript and no longer does. Both improvements apply to sessions opened with these flags:

```bash
claude --resume
claude --continue
```